**Q: Is there a way to work with my Livestorm webinars from inside Claude?**

Yes. Livestorm has a listing in the Claude marketplace at claude.com/marketplace/plugins/livestorm, with the tagline "Manage and analyze your webinars from Claude". The listing says the plugin lets you manage your Livestorm events, sessions and attendees directly from Claude. Those three nouns describe its scope: the events you set up, the sessions that belong to an event (a morning and an afternoon session, for example), and the people who register or attend. The page carries an "Add to Claude" link, which opens in a new tab.